Two engineers at the same manufacturer compare notes after an app update. Both use Claude Desktop on a third-party deployment, where an outside provider serves the models, and both rely on the short model name `opus`. The one in Chicago now gets a newer model, while her colleague in Tokyo, on Amazon Bedrock, still gets the older one.

Claude Desktop v19.39161.7 (2026-12-21) can explain the gap. It changed `opus` to mean Opus 5.6 and `sonnet` to mean Sonnet 5.6 with all providers and most gateways, with two exceptions that kept older models. One was Amazon Bedrock in Europe, Japan and Australia where AWS has the new models only as `global.`. The other was Bedrock Mantle while it lacks them. An administrator who wants to choose what the names mean sets `anthropicFamilyTier` on an entry in the `inferenceModels` setting.